One engineer at a drone-mapping startup wants Claude Mythos 5.2. Another wants to build on Managed Agents. Both need to update the flight-planning assistant's instructions when wind limits change mid-session, and the candidates are Amazon Bedrock (bedrock-runtime) and Claude Platform on AWS.

The feature is mid-conversation system messages, and neither candidate lists both wishes together:

| | Amazon Bedrock (bedrock-runtime) | Claude Platform on AWS |
| --- | --- | --- |
| APIs | Messages API, through InvokeModel only (not Converse) | Messages API and Managed Agents |
| Mythos models | Claude Mythos 5.2, Claude Mythos 5.1 | None |

Choosing Claude Mythos 5.2 means bedrock-runtime, with a `{"role": "system"}` message appended to `messages`. Choosing Managed Agents means Claude Platform on AWS, with a `system.message` event that applies to that turn and all later turns, on a listed model such as Claude Fable 5.2 or Claude Opus 5.6.